Developers working on the Claude API, Amazon Bedrock, Claude Platform on AWS, or Claude Models on Google Cloud (Anthropic managed) can equip Claude Managed Agents with skills, which are filesystem-based packages of domain expertise. Support on all four of those platforms is at the beta stage. The beta header associated with the feature is `managed-agents-2026-04-01`.